A QA tester has the Claude in Office Python reference bootstrap server, from Anthropic's `anthropics/financial-services` repository, running on his own machine with a fake token. He wants to see what an employee working in Word would get back, without opening Word.

A curl request to the local `/bootstrap` endpoint answers that:

```bash
curl -H "Authorization: Bearer $TOKEN" \
     -H "X-Claude-User-Agent: claude-word/1.0.0" \
     http://127.0.0.1:8080/bootstrap
```

The request goes to `http://127.0.0.1:8080/bootstrap` and carries two headers. `Authorization: Bearer $TOKEN` passes the token that `mint_dev_token.py` produced and that was saved in the `TOKEN` variable. `X-Claude-User-Agent`, here `claude-word/1.0.0`, is the header that the add-in sends, and the server parses the Office host from it. The endpoint returns the `skills` and `mcp_servers` assigned to that caller.